**Our bot lists pending Claude Enterprise limit requests with a `read:spend_limits` key. I want to add Approve and Reject buttons. What changes?**

You need two more endpoints and a broader key. In the Spend Limits API, each decision is a `POST` against the request's ID:

```
POST /v1/organizations/spend_limit_increase_requests/{id}/approve
POST /v1/organizations/spend_limit_increase_requests/{id}/deny
```

Note that the rejecting route is named `deny`. All `POST` endpoints in this API require the `write:spend_limits` scope on the Enterprise Admin API key, and that includes denial as well as approval. Your current scope covers only `GET` calls. The organization's primary owner creates keys in claude.ai and selects their scopes, so ask them for one that has `write:spend_limits` for the buttons and `read:spend_limits` for the listing.